An engineer at a parts supplier forwards a paper to the legal department in some alarm: lawyers in another company's lawsuit want her to answer questions under oath. The associate general counsel needs to know what this involves.

The subpoena-triage skill in Anthropic's claude-for-legal litigation-legal plugin classifies this as a third-party deposition subpoena, meaning that someone wants an employee to testify. According to the skill, this type raises issues of scope, relevance and burden. It may call for a motion to quash, a request that the court set the subpoena aside, and it requires witness preparation.

So counsel should plan time to prepare the engineer while weighing objections. The skill has Claude check the specifics against the forum's researched rule, because subpoena types follow different rules.